Anthropic's "How to integrate APIs seamlessly" (October 27, 2025) suggests a way to turn API specifications into action items with Claude.ai. A developer uses the web search feature or pastes the API documentation into Claude, then asks for "integration risks ranked by likelihood." According to the article, Claude identifies patterns in the specifications and highlights specific issues, namely rate limit thresholds, required headers and field-level nullability (whether an individual field can be null).